A chief financial officer is tired of deals waiting on legal review and wants to know where the vendor behind her legal team's AI software says it is headed.

Her team uses GC AI, a Claude-powered platform on which in-house lawyers research questions, review contracts and draft documents. Cecilia Ziniti, Co-founder and CEO of GC AI, set out the company's direction in Anthropic's customer case study. She said the roadmap is focused on "making the legal function operate at the speed of the business and driving more agency across all a company's legal needs." Ziniti added what that amounts to in her view: "That means proactive legal operations and more strategic impact." These words are Ziniti's statement of the roadmap's focus, so the CFO should read them as GC AI's stated aim for a legal department that keeps pace with the business.